**`np.dot` as a similarity score for Voyage AI embeddings**

`np.dot`, NumPy's dot product function, is sufficient for scoring similarity between Voyage AI embeddings in Python. The reason is that these vectors are normalized to length 1, which makes dot-product similarity and cosine similarity the same. In this example the vectors come from `voyage-4`:

```python
import numpy as np
import voyageai

vo = voyageai.Client()
documents = ["Sample text 1", "Sample text 2"]
query = "When is Apple's conference call scheduled?"

doc_embds = vo.embed(documents, model="voyage-4", input_type="document").embeddings
query_embd = vo.embed([query], model="voyage-4", input_type="query").embeddings[0]
similarities = np.dot(doc_embds, query_embd)
```